**Lint rule banning `Type` on Claude's built-in tools: any exceptions?**

*Our team wants a check that flags any Anthropic-defined tool struct in Go that sets `Type`, since empty literals are cleaner. Would that produce false positives?*

It would, for one family. In the Anthropic Go SDK, the tool-search params are the only Anthropic-defined tools that a bare `{}` cannot declare. On `ToolSearchToolRegex20251119Param` and `ToolSearchToolBm25_20251119Param`, `Type` is a string enum, and the developer has to assign it. Allow those two structs in your rule, or reverse the check for them and require the field.

The other Anthropic-defined tool structs use `constant.*` types for `Name` and `Type`, and the zero value of those types marshals correctly. Your rule is safe for structs such as `WebSearchTool20260318Param` and `ToolBash20250124Param`.